**Q: We run Claude Platform on AWS in a couple of regions. If my poller points at just one regional endpoint, will it miss Safety Cases from the other?**

It won't. With the beta Safety Cases API on Claude Platform on AWS, any region's base URL works, because each one returns the Safety Cases of every region. One poller against one base URL is enough.

You don't have to pick a workspace either: the `anthropic-workspace-id` header isn't needed for these requests. Authenticate with your AWS credentials and send the `anthropic-version` header. Since the IAM actions for Safety Cases cover every workspace, limit which principals receive them.